**Parent organization keys on the Claude Academy enrollments endpoint**

A key for a parent organization gets a 404 from `GET /v1/organizations/academy/enrollments`, the Admin API call that lists Claude Academy course enrollments for a Claude Enterprise organization. What works is a key created in claude.ai, inside the organization whose enrollments are wanted. The response is identical to the 404 that an organization with HIPAA readiness enabled receives, and that second case has no fix. Since the error doesn't reveal which cause applies, look into both.